**Read the setup log before clearing a failed MCP tunnel sync**

Order matters when Argo CD fails during setup of a Claude Enterprise MCP tunnel. The error comes first: view it with `kubectl -n mcp-tunnel logs job/mcp-tunnel-setup` and fix its cause. Cleanup comes second, and it destroys that log along with the setup Job:

```bash
kubectl delete job,sa,role,rolebinding,netpol -n mcp-tunnel \
  --field-selector metadata.name=mcp-tunnel-setup
```

Should something still be there afterward, open it with a tool such as `kubectl edit` and take out the finalizer named `argocd.argoproj.io/hook-finalizer`. The commands assume the install name `mcp-tunnel`; swap in your own if it differs.